**Zoom Cobrowse JWT header: which signing algorithm?**

HS256. According to the Cobrowse SDK authorization reference in the partner-built Zoom plugin (part of Anthropic's knowledge-work-plugins repository on GitHub), the JSON Web Token (JWT) used for a Zoom Cobrowse session carries this header:

```json
{
  "alg": "HS256",
  "typ": "JWT"
}
```

The `alg` field names the algorithm that signs the token, here HS256, and the `typ` field marks the token as a JWT. The reference shows a single header for Cobrowse tokens, and its customer and agent examples both pass `{ algorithm: 'HS256' }` when signing, so the header matches for both roles.